"Can we skip provisioning storage and let Anthropic hold everything?" asks a developer building an internal recipe-scaling tool for a bakery chain.

Not with Enterprise Frontier Safeguards (EFS), in beta on Claude Models on Google Cloud (Anthropic managed). EFS needs a bucket that the customer owns, in Google Cloud Storage. Create a new bucket and reserve it for this Anthropic organization alone. The exception is an organization that already has a bucket, which can use that one.

To add it, an admin opens the Data retention page in the Claude Console at platform.claude.com/data-controls/retention and selects **Organization** at the top of the page. Only the bucket is required at this stage. A customer-managed encryption key is optional, and a workspace without one uses an Anthropic-managed key.